**Q: I'm doing the Research Desk workshop on my own, with no instructor around. Is there any built-in help for working through the stubs?**

There is, through Claude Code. Open the `research-desk/` directory of anthropics/cwc-workshops in Claude Code, and the `/workshop` skill bundled with it acts as a coach. You invoke it with commands such as these:

```
/workshop act 1
/workshop next
```

The workshop's walkthrough, `WORKSHOP.md`, is divided into acts that fill in the numbered `TODO(workshop-N)` stubs left on the `main` branch. The `/workshop` skill makes or guides each of those changes and explains it as it goes.